**Q: For a small Go health-check routine that calls Claude, I'd like no OpenTelemetry at all. Do I have to remove our tracer provider registration to get that?**

No, the registration can stay where it is. The Anthropic Go SDK has a client option for this case, `option.WithoutOpenTelemetry()`. Pass it at construction, and you get a client that does not use OpenTelemetry:

```go
client := anthropic.NewClient()
quietClient := anthropic.NewClient(option.WithoutOpenTelemetry())
```

Give `quietClient` to the health-check routine and keep using `client` for the calls you want traced. The option takes no arguments, and it is supplied when you build the client with `anthropic.NewClient`.